An office manager at an architecture studio holds the built-in Admin role in Claude and expects that to be enough for any settings page. Asked to review the meetings feature's settings before a staff demo, she finds she can't open the page at all.

On Claude Enterprise plans, the Claude Meetings (beta) page in organization settings requires Owner access (Manage), and the built-in Admin role can't open it. Owner access, also in beta, is a permission that gives a custom role all the admin permissions of an Owner.

To give her that access, an Owner goes to Organization settings > Roles, opens or adds a role, turns on Owner access on the Permissions tab, and clicks "Save role." She must be in a group assigned to that role, with her own role set to "Custom."